**Can I paste the EFS CloudFormation template from Anthropic's docs and deploy it to save a step?**

Don't. That copy of the Enterprise Frontier Safeguards (EFS) template for a customer-held S3 bucket is for review only: `o-xxxxxxxxxx` is a placeholder for Anthropic's AWS organization ID. Use the file that the Claude Console gives you.

The ID matters because it is part of who the roles trust. The ingest, read, maintenance, media-erasure and verify roles accept a caller only when it:

- belongs to AWS account `804820989669`,
- has an ARN matching `arn:aws:iam::804820989669:role/anthropic-storage-broker-*`, and
- has an `aws:PrincipalOrgID` equal to Anthropic's AWS organization ID.

In the review copy, that last check compares against the placeholder instead of the real ID.